**The `id` of an `agent.tool_use` event**

`id` on an `agent.tool_use` event is the value you pass as `tool_use_id` when confirming a call in Claude Managed Agents (beta). Here it belongs to a `bash` call paused by an `always_ask` policy, which holds each call for your approval:

```json
{
  "type": "agent.tool_use",
  "id": "sevt_01def...",
  "name": "bash",
  "input": {
    "command": "pip install -r requirements.txt"
  },
  "evaluated_permission": "ask",
  "evaluation": {
    "type": "always_ask"
  },
  "processed_at": "2026-03-25T14:01:45Z"
}
```

`evaluated_permission` gives the outcome, and `evaluation.type` names the policy that produced it.